After turning on group mappings, the IT lead at an advertising agency on Claude's seat-based Enterprise plan notices that new interns are landing on Premium seats. He meant them to have Standard.

The interns are in no seat type group, and such a user gets the highest available seat type by default. On all plans except single-seat Enterprise, seat types can optionally be tied to Identity Provider (IdP) groups. Under User provisioning, in the Assign seat tiers to IdP groups section, he clicks "Add" next to each seat type, selects the corresponding IdP group and puts the interns in the group mapped to Standard.

Single-seat Claude Enterprise works differently. Seat type mapping does not apply there, and every provisioned user is automatically assigned an Enterprise seat, provided one is available in the organization.